**Rolling back a Plugin with the Claude API**

Rolling an organization-owned Plugin back to an earlier version means choosing a different stored version to serve to members. The choice has a lasting effect, called pinning: versions uploaded afterwards through the API are still stored, yet they stop changing what members are served. Neither the API nor claude.ai can currently undo a pin.

```http
POST /v1/organizations/plugins/{plugin_id}
```

The Claude API's beta endpoint that makes this change is Update Plugin.